**The root `SKILL.md` of a scaffolded Claude Code plugin**

`~/.claude/skills/my-tool/SKILL.md` is the root skill that Claude Code's `claude plugin init my-tool` command creates. Because it sits in the personal skills directory, it counts as a personal skill too, and you invoke it by the bare name. Skills you add under the plugin's `skills/` directory follow the usual plugin rule and carry the plugin name as a prefix:

```
/my-tool            root skill (not /my-tool:my-tool)
/my-tool:example    a skill under skills/
```